`message_delta` is the streaming event type to watch for context editing results on the Claude API. When a streamed request uses context editing (beta header `context-management-2025-06-27`), the final `message_delta` event includes `context_management.applied_edits`, the list of edits that were applied.

```json
{
  "type": "message_delta",
  "delta": {"stop_reason": "end_turn", "stop_sequence": null},
  "usage": {"output_tokens": 1024},
  "context_management": {
    "applied_edits": [
      // ...
    ]
  }
}
```